`client.beta.messages.toolRunner` in the Anthropic TypeScript SDK runs a browser agent with a provider's driver, the object that operates the browser for the beta browser toolset. Create the driver, run and iterate inside `try`, and close the driver in `finally`. Both `example-browser-provider` and `ExampleBrowser` are invented names to replace with a real provider's.

```typescript
import Anthropic from "@anthropic-ai/sdk";
import { ExampleBrowser } from "example-browser-provider"; // made-up provider

const client = new Anthropic();
const browser = new ExampleBrowser();
try {
  const runner = client.beta.messages.toolRunner({
    model: "claude-opus-5-6",
    max_tokens: 1024,
    tools: [browser],
    messages: [{ role: "user", content: "Open example.com and tell me its heading." }]
  });
  for await (const message of runner) {
    console.log(message);
  }
} finally {
  await browser.close();
}
```